**"A supplier quote, not awarded"**

"A supplier quote, not awarded" is the wording that the `supplier-quote-request` skill in Claude for Manufacturing prescribes for citing a bid that the estimator wants to use before the buyer has decided. Such a bid has no selection record, which is the record written only when the buyer states a decision naming a supplier from the comparison. A bid lacking that record is not a sourced line, so it does not have the standing of the sourced outside-processing line that an awarded bid passes to `quote-build`.